Two tickets land on Rafael's desk at a hotel chain's IT team. In one, the agents' app in Zoom Contact Center shows no information about the current conversation. In the other, a guest taps the chat button and no window appears.

The decision tree in the Zoom plugin's Contact Center runbook (Anthropic's knowledge-work-plugins repository) covers both symptoms.

When a Contact Center app has no engagement data, it points to missing SDK `config` capabilities or the wrong runtime context. Rafael reviews what the app declares in `zoomSdk.config(...)` and where it is running.

When a channel UI does not open, the tree names three candidates: an invalid `entryId` or `apiKey`, missing initialization, or a wrong mapping between service and channel. Chat uses an `entryId`, so he verifies that value, confirms the service is initialized, and checks that it matches the chat channel.